`/corporate-legal:diligence-issue-extraction [folder]` is a command in the M&A module of Anthropic's Corporate Counsel Plugin. It reads documents from a virtual data room (VDR), the repository of deal documents used in diligence, and extracts the issues it finds. The issues come out organized by category and written in house format, meaning the format the user's team uses.

```
/corporate-legal:diligence-issue-extraction [folder]
```